A chief of staff is asked whether an AI her engineers like has any track record outside programming. She needs named examples for a leadership memo. Anthropic's article "More ways to work with Claude: Sheets, Whiteboards, and Interactive Connectors" quotes several customers. Accenture said, "Claude is helping us transform the way our legal teams work." Datadog said its product managers use Claude "to move from an idea to a feature brief, PRD, and testable prototype much faster," a PRD being a product requirements document. Another customer said its FP&A (financial planning and analysis) team used to spend about 10 hours every forecast cycle on slides, commentary and validation, and that automating the assembly work in Claude brought it down to under 30 minutes. These are the customers' own claims.